Taking a Claude Platform service account out of a workspace needs two IDs in the URL, whereas viewing or adding its explicit memberships needs only one. For Workload Identity Federation, where a service account is the identity federated tokens act as, the Admin API removal call is `DELETE /v1/organizations/service_accounts/{service_account_id}/workspaces/{workspace_id}`. Viewing and adding are `GET` and `POST` on `/v1/organizations/service_accounts/{service_account_id}/workspaces`. Drop the `/workspaces` suffix, leaving `/v1/organizations/service_accounts/{service_account_id}`, and the same two verbs read and update the account record instead.